# Worked example: redeploying an artifact with the TypeScript Agent SDK

A team keeps a route overview as an artifact, a hosted page published from a local `.html` or `.md` file by the Agent SDK's `Artifact` tool. The example assumes a session where the tool can publish: it is off by default in Agent SDK sessions, and API-key sessions don't meet the artifact availability conditions.

The first publish creates the page:

```typescript
const create: ArtifactInput = {
  action: "publish",
  file_path: "routes.html",
  title: "Delivery routes",
  icon: "map",
};
```

Because `routes.html` contains no `<title>` tag, `title` names the page in the browser tab and the gallery. The word `map` sets the tab icon; `icon` takes one short generic word, and Claude leaves out the deprecated `favicon` field.

After an edit, the update points at the existing page (`artifactUrl` holds its address):

```typescript
const update: ArtifactInput = {
  file_path: "routes.html",
  url: artifactUrl,
};
```

With `url` present, the artifact changes in place and no second one is created. Three omitted fields each preserve something. Without `icon`, which Claude drops on updates, the stored icon remains. Without `capabilities`, the stored declaration of runtime capabilities, such as connectors the page may call, remains. Without `contract`, the page keeps running against its current runtime version.

Later the page no longer needs its capabilities, and the team wants the newest runtime:

```typescript
const cleanup: ArtifactInput = {
  file_path: "routes.html",
  url: artifactUrl,
  capabilities: {},
  contract: "latest",
};
```

The empty object clears the declaration, and `"latest"` upgrades the runtime. A specific version in `contract` would pin the page or roll it back. Both fields require Agent SDK v0.3.235 or later. A non-empty `capabilities` value is keyed by capability name, and the artifact service rejects the publish if it names a capability unavailable to the account or carries an invalid config.